Between patient appointments at a veterinary clinic, Dr. Okafor used her phone to keep work moving with Claude. The feature she used for that has been shut off, and she is asking what to reach for now.

Anthropic answered this in the Claude changelog entry of December 11, 2026 that retired Dispatch in Claude Cowork. To keep working from a phone, the entry directs users to two options: Cowork in the cloud, or Projects (beta) on eligible plans. The cloud route works because Claude Cowork can now run in the cloud, which lets a person start and check on tasks from mobile as well as from web or desktop. Projects is still in beta and is limited to eligible plans, so Dr. Okafor's choice depends partly on the plan she has.